**Trading cost against latency in Claude Code on Amazon Bedrock**

When you want to balance what Claude Code requests cost against their latency, Amazon Bedrock offers service tiers. Claude Code can ask for `default`, `flex`, or `priority` on the Invoke API, though which tiers exist depends on the model and the region. Requests sent to Mantle or through a Claude apps gateway ignore the choice. You make it with the `ANTHROPIC_BEDROCK_SERVICE_TIER` variable, for example `export ANTHROPIC_BEDROCK_SERVICE_TIER=priority` in Bash or Zsh, or `$env:ANTHROPIC_BEDROCK_SERVICE_TIER = "priority"` in PowerShell.